**What the `Bash` tool keeps between commands**

`Bash`, the built-in Claude Code tool that executes shell commands in the TypeScript Agent SDK, keeps the working directory from one command to the next. That includes commands issued in later turns of a multi-turn session, although there are limits on which directory changes carry over. Shell state is treated differently: things such as exported environment variables do not persist, so a variable exported in one call is not set in the following call.